Before shipping a nightly sales-report generator on EC2, an engineer wants to confirm from a shell that the instance's AWS identity can sign in to the Claude API, without running the application.

The setup is Workload Identity Federation over the STS path, and it can be verified by hand. From inside the workload, the engineer gets an STS-issued token with the AWS CLI:

```bash
JWT=$(aws sts get-web-identity-token \
  --region us-east-1 \
  --audience "https://api.anthropic.com" \
  --signing-algorithm RS256 \
  --duration-seconds 300 \
  --query WebIdentityToken --output text)
```

The command relies on the workload's ambient AWS credentials, and the query flag extracts just the token as text. The next step is to exchange `$JWT` directly at the Claude API token endpoint, `https://api.anthropic.com/v1/oauth/token`, and inspect the response. A working setup returns an `access_token` starting with `sk-ant-oat01-`.